An assay development lead has six kinds of numbers to file from his team's runs: the share of living cells, a concentration read off a standard curve, a purity ratio, a fold quantity, a recovery percentage and a variability percentage. He expects each to need its own field name.

All six share one. The field classification guide in the instrument-data-to-allotrope skill (Bio-Research plugin, anthropics/knowledge-work-plugins) treats them as calculated or derived data, meaning values computed from raw measurements, and stores each in the Allotrope Simple Model (ASM) field `calculated-result`. The guide's examples are viability % (95.2%), concentration from a standard curve (125 ng/µL), the 260/280 ratio (1.89), relative quantity (2.5x), % recovery (98.7%) and CV% (2.3%). This category belongs under `calculated-data-aggregate-document`, and each entry's `calculated-data-name` says which quantity the result represents.